An engineering manager at a regional library consortium wants her coding agent to follow the team's habits when working on the catalogue software. She assumes this means a project of its own, with groundwork to finish first, so she keeps postponing it to next quarter.

The feature she needs is CLAUDE.md, the file of conventions, commands, architecture and common mistakes that Claude reads at the start of every Claude Code session. Setting it up has no prerequisites. The infrastructure comes to three things: a repo, Claude Code installed, and one engineer who knows the codebase well. Her consortium has the repo and a developer who has maintained the catalogue for years. Once Claude Code is installed, that developer can run `/init` in the repo to generate a starting file and cut it down to what a new joiner needs on day one.